**Channel manager (Claude Tag)**

A channel manager in Claude Tag is a member of the Claude organization who is named to set up specific Slack channels, without holding the Owner role. For each channel assigned to them, the channel manager sets the default model, adds repositories that their own GitHub account is an admin of, and manages credentials and plugins in the channel's own bundle. A bundle is a named set of connectors, repositories, allowed domains, plugins, and instructions.